A natural break, such as the first request after a compaction, is the recommended moment for a change that invalidates the Claude prompt cache. Compaction stops a long loop from carrying its whole history forward. The request that triggers it is a poor choice: it still holds the full conversation and writes it to the cache again, and on an earlier model it cost nearly as much as changing mid-session. Models that run the prefix check can still return a 400 error for system prompt or `tools` edits at such a break.